A portfolio manager has a long backlog of AI proposals from across the business and is being judged on how many pilots she launches. She wants a way to argue for funding fewer of them. Eric Pace, Head of AI at Cox Communications, put that position in one line in a June 25, 2026 Q&A with Anthropic: "I don't need a thousand flowers to bloom, I need 10 that produce value." He said it while explaining how a company of 15,000 colleagues keeps its AI work from splintering into disconnected projects. At Cox, by Pace's account, people have latitude to build, but ideas pass through a funnel where use cases can be gated, and the goal he stated is a small number of projects that produce value.